Two developers run a product catalog service for online shops, with Claude Managed Agents self-hosted under Docker Compose. Their agent rewrites thousands of product descriptions by scripting a crowd of helper agents, and the count working at once regularly nears 128. One developer has been searching for the `server.resources` block that a friend with a Kubernetes cluster mentioned.

That block belongs to the Kubernetes server values file. On Docker Compose, the way to size the server is to size the host, meaning the machine it runs on.

The helpers come from dynamic workflows (beta), where an agent writes a script that starts many agents. Each server runs up to 128 workflow agents at once with the default `scheduler.max_concurrent_turns`. Since the catalog runs often approach that figure, the developers should size the host to give each server 4 vCPUs and 8 GiB of memory, plus 1 GiB if they use the Files API.